Priya administers two organizations for her company: a Claude Enterprise organization for staff and a Claude Console organization for the engineering team. She wants one script that reports how much each person may spend and how much each has already used, and she plans to point it at both organizations.

The Claude API endpoint for this report is List Effective Spend Limits, `GET /v1/organizations/spend_limits/effective`. It lists each member's effective spend limit and period-to-date spend. It is supported for Claude Enterprise organizations only, not for Claude Console organizations, so Priya should run her script against the Enterprise organization alone.

The endpoint has one error code of its own, `organization_type_not_supported`, which comes with HTTP status 400. Her script should recognize that code and report it by name, so that whoever reads the log can check which type of organization was called.